**Telling HTTP failures from non-HTTP failures in Cowork monitoring**

The value `"undefined"` in a Cowork failure record means that the API request to Claude failed with a non-HTTP error. An HTTP failure instead shows its HTTP status code, written as a string, so queries against the exported data should treat the field as text. Both kinds of value appear in the `status_code` attribute of the `api_error` event, which Team and Enterprise organizations receive through Cowork's OpenTelemetry export.